# Design note: marketplace plugins and the security scan in Claude Desktop on 3P

**Problem.** An organization enabled `skillScanningEnabled` (since version 3.1623.0), the key that scans skills and plugins users create or upload in Claude Desktop on 3P (third-party mode), and assumed every plugin was now checked.

**Finding.** Plugins from marketplaces are not scanned. Neither are items saved before the key was enabled, files changed another way such as by a Code session, skills in `.claude/skills` folders, or files named as PDFs, Office files, databases, lock files or most media types. Most programs and archives, and files like `.docm`, also go unscanned and bring a caution.

**Decision.** Set `userPluginMarketplacesEnabled` (boolean, since version 1.37937.0) to `false`. The app then hides marketplaces the organization did not add and normally leaves their plugins unloaded. Users should be told that this normally also stops /plugin-authoring and plugins in skills folders, including their hooks and servers. Setting the key back to `true` brings the marketplaces back.

**Supporting work.**

- Restrict marketplaces in Claude Code managed settings too, since those usually win without `parentSettingsBehavior: merge`.
- Note that the key does not limit Claude Code in a terminal.
- Use `deploymentMode` to keep users in third-party mode. The key applies only in that mode, and choosing Claude.ai at sign-in lets a user leave it.

**Visibility.** To see what the scan did review, set `otlpEndpoint` and keep `otlpDesktopLogLevel` at a value other than `off`. Each finished scan produces one collector record with the name, a scan id, the verdict and the model's summary, which may quote the files.